**How the Zoom plugin maps the Video SDK for React Native**

Anthropic's knowledge-work-plugins repository on GitHub includes a partner-built Zoom plugin, a Claude plugin for planning, building and debugging Zoom integrations. Its video-sdk skill carries a reference file for React Native called the module map, stored at `partner-built/zoom-plugin/skills/video-sdk/react-native/references/module-map.md`. The map is a short outline that sorts the Zoom Video SDK for React Native into three areas: the core wrapper, the helpers, and the types and enums.

The core wrapper comes first, and it is the only area for which the map gives module names. It lists `native/ZoomVideoSdk` and then a group that it calls the provider/hooks modules. Four names make up that group: `ZoomVideoSdkProvider`, `hooks/useZoom`, `hooks/useSdkHandler` and `hooks/useSdkEventListener`. Counting the native module, the core wrapper therefore has five named entries, three of which begin with the `hooks/` path.

Helpers form the second area, and the map describes them by feature. There are five lines. One covers session and user helpers, and another covers audio, video and share helpers. Chat is paired with the command channel on a third line. Recording, live stream and live transcription share the fourth, and the fifth gathers the phone, CRC, annotation and subsession helpers.

The two areas are read differently. A developer can take an exact identifier such as `hooks/useZoom` from the core wrapper list, while the helper list shows which feature group a topic such as live transcription belongs to. The third area, types and enums, completes the outline.